Passing `--profile` to the latest version of the Claude Platform `ant` CLI removes other credentials from its API requests, unless a key or token is piped to the command. Requests disregard `ANTHROPIC_API_KEY` and `ANTHROPIC_AUTH_TOKEN`, and any `Authorization` or `X-Api-Key` line in `ANTHROPIC_CUSTOM_HEADERS` is dropped. That makes the flag the way to use a named profile while either credential variable remains set.

```bash
ant --profile other-ws models list
```